**Keeping credentials out of Claude Code subprocess environments**

The Bash tool, hooks and MCP (Model Context Protocol) stdio servers all run as subprocesses of Claude Code, each with an environment. To remove Anthropic and cloud provider credentials from those environments, Claude Code gained an environment variable in version 2.1.83, dated March 25, 2026. The stripping was turned on by giving the variable the value `1`:

```
CLAUDE_CODE_SUBPROCESS_ENV_SCRUB=1
```